# Troubleshooting the `mcp-inspector` Command Line

`mcp-inspector` is the binary that `npx @modelcontextprotocol/inspector` runs to start the MCP Inspector, the testing tool for Model Context Protocol servers. It is a thin launcher that owns just the mode flag and `-h` / `--help`, and most of the surprises below follow from its parsing rules.

**Symptom: `Specify at most one of --web, --cli, or --tui.`**
Two mode flags were passed. Keep one, or drop both to get `--web`, the default.

**Symptom: a mode flag seems to be ignored.**
It probably follows the server command. The first token that is not `--web`, `--cli` or `--tui` ends launcher parsing, and the remainder is forwarded to the client unchanged. This rule is what allows a server to take its own `--cli` argument:

```bash
mcp-inspector --cli node server.js --cli   # mode is CLI; the trailing --cli goes to server.js
```

**Symptom: `--help` prints the launcher's help, not the CLI's flags.**
With no mode flag, the launcher answers `-h` or `--help` itself and exits. Add a mode flag and the request is forwarded, which yields the CLI's full flag reference:

```bash
mcp-inspector --cli --help
```

**Symptom: `mcp-inspector node server.js --help` exits without connecting.**
The cause is the same. Without a mode flag, the help flag is caught anywhere on the line, even after a server command.

**Symptom: a browser window opens on every launch.**
That is the Web client's normal behavior: it prints a URL containing a per-launch API token and opens it. Setting `MCP_AUTO_OPEN_ENABLED=false` stops the automatic opening.